Four components are key to governing AI in a life sciences organization: access controls, usage guidelines, quality standards and compliance protocols. Together they form a framework whose policies weigh protection against productivity, so that risk is managed and innovation remains possible. An AI program lasts better when this work is prioritized early. That is the position of Anthropic's Enterprise AI Transformation Guide for Life Sciences.